Cleanup code in an aquarium-monitoring service wipes the pending connection from the session whenever anything goes off the happy path. Hobbyists who hit a small detour then have nothing to resume. The developer needs to know which detours should survive.

In connector sign-up with Claude (signing in with Claude is a beta service), your server saves Claude's authorization request and then sends its own sign-in request to `auth.claude.com`. Keep the saved request in three outcomes:

- The email address matches an existing account that needs a login first. Ask for a new login.
- Your sign-in request returns `access_denied`. Show your login page with a way to cancel.
- Your sign-in request fails for another reason. Offer to try again.

Keeping it doesn't extend it. If you saved it more than 30 minutes before the redirect, ask the person to connect again from Claude.